**Design note: where git settings live when a Claude Code runner uses the Anthropic git proxy**

*Scope:* self-hosted environments, in public beta on Team and Enterprise plans, with runners started using `--use-anthropic-git-proxy`.

**What the session no longer needs.** Under the proxy, also called Anthropic-managed git, Anthropic serves git for sessions. For a served user session, the runner's clone and the session's fetches and pushes pass through Anthropic using the GitHub OAuth token stored for the session's creator. The image therefore holds no SSH keys, `.netrc`, credential helper, or similar credentials for the session itself.

**What the host still needs.** Two kinds of push bypass the proxy: the runner's `--push-outcome-on-release` push and any push made in a `post-session` hook. Both use the runner host's own git credentials and its network path to `github.com`. A deployment that uses either one must keep supplying those credentials.

**What gets wiped.** At startup and before each session, the runner deletes and replaces the global git config of the user it runs as. No backup is made, so a login or credential helper kept there disappears. Only the settings that the `--configure-git` flag writes are stated to survive. The global config covers three locations:

| Location | Condition |
|---|---|
| `~/.gitconfig` | always |
| the file named by `GIT_CONFIG_GLOBAL` | when the variable is set |
| the whole `$XDG_CONFIG_HOME/git` directory | `~/.config/git` by default |

**Resulting placement rules.** Non-secret settings, including identity and `safe.directory`, go in the system git configuration:

```dockerfile
RUN git config --system --add safe.directory '*'
```

Credentials for host pushes stay out of all three global locations. The runner process runs as a dedicated user or inside a container, never as an operator's own user.